**When a new model tops the public leaderboards, doesn't that tell me it'll be better for my research?**

It tells you little. AI Fluency for Scientists, the beta course on Claude Academy, points out that new models arrive often and their public scores say little about your particular work. The course instead has you create a repeatable benchmark from tasks you care about; the one you build has five tasks. With it, you can tell within minutes whether a new release is better at what you do. You are also asked to decide ahead of time what you will do once a model does improve on those tasks.